**Two routes to Claude, and who runs each one**

A developer reaches Claude either through Anthropic's first-party Claude API or through a cloud provider's platform. The first-party route gives direct access to the newest models and features, and Anthropic handles billing and support. It suits new integrations, teams that want the full feature set, and anyone who wants a direct relationship with Anthropic.

The cloud route runs through AWS, Google Cloud, or Microsoft Azure and plugs into that provider's billing and IAM (identity and access management). It fits organizations with existing cloud commitments, specific compliance requirements, or a wish to consolidate cloud billing. Which features are available, and when they arrive, differs from one platform to the next.

Cloud platforms fall into two groups by operator. Anthropic operates three of them: Claude Platform on AWS, Claude Models on Google Cloud (Anthropic managed), and Microsoft Foundry on Microsoft Azure. Partners operate the other two: Claude Models on Google Cloud (Google managed) and Amazon Bedrock on AWS. Bedrock appears under two names, Claude in Amazon Bedrock (`bedrock-mantle`) and Claude on Amazon Bedrock (`bedrock-runtime`).

Request size shows the grouping clearly. All three Anthropic-operated platforms support Messages and Token Counting requests of up to 32 MB. The partner-operated platforms set their own limits: 20 MB on Bedrock and 30 MB on Claude Models on Google Cloud (Google managed). Each of these figures is well below the 128 MB that the first-party Claude API allows for Messages. The platform's own documentation has the current values.